Dana is an IT administrator preparing a side-by-side comparison of the two ways to buy Claude for her company. She has filled in seats, currency and payment rows, and she has pencilled in "sales contract only" next to the HIPAA line, assuming that an online purchase wouldn't cover it.

That entry needs correcting. HIPAA-readiness and a BAA are available on both forms of the Claude Enterprise plan: self-serve, which is purchased online, and sales-assisted, which is purchased through Anthropic's Sales team. Eligible organizations can enable a HIPAA-ready configuration and accept a BAA from organization settings. Dana can mark the row "Available" in both columns and note that it applies to eligible organizations. The rows that really differ are the seat minimum, payment methods, accepted currency and usage billing.